**Q: I plan to feed Tavily results from Claude Code into a script. Am I right that they come back structured, so I won't be parsing loose text?**

Yes, that's correct. The Tavily plugin for Claude Code structures its results as JSON, the common text format for structured data, and its listing in the Claude marketplace gives easy downstream processing as the purpose. Downstream processing means whatever happens to the results afterward, and your script is one such step. The crawl skill also has a file output worth knowing about when you plan a pipeline: the plugin can crawl entire websites into local markdown files.